Blocks with `type: "bash_code_execution_output"` in an Anthropic API response contain the file IDs of content that Claude generated with the code execution tool, such as plots or reports. The generated files are stored in the tool's container and can be downloaded with the Files API. The Claude Academy course Building with the Claude API passes the ID to its own Python function:

```python
download_file("file_id_from_response")
```